**Joining saved and resumed text in a Claude Messages API stream**

Joining is the last step of resuming an interrupted Messages API stream: the app combines the text it saved before the break with the text Claude sends afterward. The right join depends on where the break fell. When it fell between two words, a space is needed, so "appears as" and "a single" become "appears as a single". When it fell inside a word, nothing is added, so "and distri" and "butes" become "and distributes". This way of resuming works for text only, on Claude 4.6 and later models.